After a streamed Claude response ends, a Java program may want to know why the response stopped, which tools were called and what usage was reported. Printed text fragments answer none of those questions. The Anthropic Java SDK collects the stop reason, the tool calls and the usage, together with the content, into one message when the stream events are fed to `MessageAccumulator`. The stream has to be read to its end first, or `message()` throws.

```java
streamResponse.stream().forEach(accumulator::accumulate);
Message message = accumulator.message();
```